A crossword helper gives Claude a small reasoning allowance for easy clues and a large one for cryptic clues, adjusting it with each question in a session. Reuse of the session history disappears whenever the allowance moves.

The cause lies in how Claude prompt caching interacts with thinking. The thinking configuration, meaning the mode and, in extended mode, `budget_tokens`, is rendered into the prompt itself. Changing it therefore always invalidates cached message blocks. What happens to the tools and system caches is model-specific: they are invalidated too on models that render the configuration ahead of them.

To keep the history cached on the Claude Messages API, the helper should choose one mode and one `budget_tokens` value per session. Comparing `cache_read_input_tokens` in the response's `usage` before and after a change shows how much of the prefix the chosen model kept.